**Am I right that playgrounds from Anthropic's playground skill aren't supposed to have an "Apply" button?**

You are. The playground skill in the claude-plugins-official repository makes a live preview one of its core requirements for every playground, the single-file HTML explorer with controls on one side and a preview on the other. The preview has to update instantly on every control change, and the skill states explicitly that there is no "Apply" button. Its list of common mistakes repeats the point: a preview that doesn't update instantly is a fault, and the fix is that every control change must trigger an immediate re-render.